Ahead of a quarterly review, an IP portfolio manager needs to see which patents her company has already saved in its patent software. She would like to pull them up in her assistant rather than search the world's patents again for documents she knows are on file.

The Patlytics connector, listed as a plugin in the Claude marketplace, can list her organization's Workspace patents as well as her Patent Vault. Its five tools include `list_portfolios` and `list_vault_patents`. Like the rest of the connector's tools, these are read-only, so listing the patents leaves them unchanged. She signs in with her own Patlytics account through OAuth, and results are scoped to her organization, so the Workspace patents she sees are her organization's.